`ant auth login --admin` performs an admin sign-in with the Claude Platform `ant` CLI. The flag keeps the scopes that a sign-in already requests and adds `org:admin` on top of them. That changes the reach of the sign-in: a usual one works in a single workspace, whereas an admin one can make changes across the Claude Console organization. The person signing in needs the admin role.

```bash
ant auth login --profile admin --admin
```